A finance analyst reviewing marketing spend wants planned and real costs for every running promotion. While she is in the CRM, the administrator asks her for a list of staff logins that are still switched on.

Two Salesforce objects cover these requests, and both have an `IsActive` field. According to the API reference in the salesforce-api skill of the salesforce plugin (anthropics/claude-tag-plugins), common `Campaign` fields are `Name`, `Type`, `Status`, `StartDate`, `EndDate`, `IsActive`, `BudgetedCost` and `ActualCost`. Common `User` fields are `Name`, `Email`, `Username`, `Alias`, `IsActive`, `ProfileId` and `UserRoleId`.

Two queries in SOQL, Salesforce's query language, each sent as `q` to `GET /query`, do the job:

```
SELECT Name, StartDate, EndDate, BudgetedCost, ActualCost
FROM Campaign WHERE IsActive=true
```

```
SELECT Name, Username, Email, ProfileId, UserRoleId
FROM User WHERE IsActive=true
```